Section 5, Original Creation, of the claude-code-playground Individual Contributor License Agreement (CLA) v2.2 contains two representations. The contributor represents that each contribution is their original creation, with a pointer to section 7 for submissions on behalf of others. The contributor also represents that their submissions include complete details of any third-party license or other restriction associated with any part of the contributions, including but not limited to related patents and trademarks, of which they are personally aware.